**No error, but the earlier reasoning is gone**

A tool-use loop on the Claude API can run without any failure while still losing work. If the code filters the previous assistant turn down to its `text` and `tool_use` blocks before sending tool results, the request succeeds, yet Claude Sonnet 5.5 resumes with no access to what it reasoned before requesting the tool. Since the API accepts the trimmed turn, no rejection points to the problem. The missing pieces are the extended thinking blocks, and they should stay in the conversation history, unchanged, rather than being silently dropped.